**Q: I'm new to the regulatory-legal plugin. Does the reg-feed-watcher have a feed for every US state regulator?**

No. The Regulatory Source Catalog, the list of options that the reg-feed-watcher skill draws on in the regulatory-legal plugin of Anthropic's claude-for-legal repository, says plainly that its coverage of US state regulators is uneven. It prioritizes states with active privacy or consumer protection enforcement. Even among the regulators it lists, many publish only HTML pages rather than an RSS feed. When a regulator has no RSS, the catalog advises one of two setups: configure it as "manual", or set up web-page change detection, which watches the regulator's page for updates. The catalog's URLs were verified as of May 2026, and it warns that feed URLs change.